For the second day running, Mei sees "Last check didn't finish" in the console of the self-hosted Managed Agents server that powers her sheet-music store's customer-help agents.

The label belongs to risk detection, which reviews agent sessions in checks. The first response to this message, or to "Failed", is to click **Run check** or wait for the next check. A repeat failure calls for a log search, shown here for Docker Compose:

```bash
docker compose logs migrate cma-server | grep 'call failed'
```

In those lines, `status` is the answer from the inference provider. Mei then confirms two things: that the server's inference credential can call `claude-haiku-5-5`, and that she has met the provider's requirements.